**`office_agents_otlp_export_configured` and `voice_mode_enabled`**

`office_agents_otlp_export_configured` reports whether an OpenTelemetry endpoint is set for Office agents monitoring. `voice_mode_enabled` reports whether the organization's setting for voice mode is on. Each is a Boolean entry, with a `name` and a true-or-false `value`, in the `settings` array that the Claude Compliance API returns from `GET /v1/compliance/organizations/{organization_id}/settings` for an organization in the API key's hierarchy.